Permission to bill a product's customers for Claude usage comes from one OAuth scope, chosen while the app is being created in the Claude Console. Under the heading **What the app can do**, the developer keeps **Bill and link to organizations** selected, and the app receives `billing:attribution`. Creating an app for Linked billing, a beta feature, also involves agreeing to the Linked Billing Beta Terms in the organization's name.